**Claude Mythos 5.2 in relation to Claude Fable 5.2**

Claude Mythos 5.2, whose model ID is `claude-mythos-5-2`, serves as the counterpart of Claude Fable 5.2 on Claude Platform. Its audience is limited to organizations that Anthropic has verified through one of its verification programs, and the Cyber Verification Program is one example. An organization running Claude Mythos 5 today should first make sure it has been granted Claude Mythos 5.2, and only then edit its model IDs. In Python, the eventual change looks like this:

```python
model = "claude-mythos-5"  # Before
model = "claude-mythos-5-2"  # After
```